**Uninstalling a plugin in Claude Code: does it clean up the MCP bundle files? Also, pressing `y` at the confirmation does nothing for me.**

Both behaviors come from Claude Code 2.1.326. Uninstalling a plugin now also deletes the files extracted from its MCP bundles (`.mcpb` and `.dxt`), unless another plugin uses the same bundle, in which case they stay. As for the key press, the uninstall, remove and switch questions in `/plugin` became lists. You move with the arrow keys, confirm with Enter, and cancel with Esc. The keys `y`, `n` and `u` no longer answer those questions.